On Amazon Bedrock (`bedrock-runtime`), the one place where Claude Sonnet 4.5 is not retired, that model does no thinking until a request sets the `thinking` parameter, and adaptive thinking is unavailable. Claude Haiku 4.5 (`claude-haiku-4-5-20251001`) has the same thinking behavior, as does Claude Opus 4.5 (`claude-opus-4-5-20251101`), a model deprecated on Anthropic-operated platforms. Thinking on any of these three means giving a token target through `thinking: {"type": "enabled", "budget_tokens": N}`. This legacy mechanism, their only one, is called manual extended thinking.